**Five mistaken beliefs about paused turns in the Claude API**

A response with `stop_reason: "pause_turn"` is an unfinished turn: the API's loop for server-side tools (code execution, web search and others) ran up to its iteration limit.

**"Claude has to be told to carry on."** No prompt is needed. Put the paused response's content into `messages` as a new assistant message, unchanged, and repeat the request. The trailing `server_tool_use` block tells the API to resume, so leave out any user message such as "Continue."

**"Only the newest paused response matters."** All of them stay in the history. A later response can open with the result of a tool call that an earlier paused response made, and a request that lacks that call gets a 400.

**"My loop already appends and resends, so it is complete."** Such a loop can skip a dedicated resume block, but it needs a ceiling on resumes or it can run forever. One pattern permits 5 and then raises `RuntimeError("giving up: turn still paused after 5 resumes")`.

**"The SDK tool runner always deals with this."** For the Python and TypeScript runners (beta), the release decides. Automatic resuming starts at `anthropic` 1.1.0 and `@anthropic-ai/sdk` 0.121.0. Below those versions the runner stops, hands back the paused turn as its final message and reports no error; a manual loop has to handle `pause_turn` there.

**"Automatic resumes don't count as iterations."** On those newer releases, every resume is charged against the runner's `max_iterations`.